**Our chatbot backend has run happily on `AnthropicInferenceAccess`. Next sprint it starts creating agents and sessions with Claude Managed Agents on Claude Platform on AWS. Same policy?**

You'll need a change. `AnthropicInferenceAccess` is the narrowest AWS managed policy sufficient to run inference, covering both synchronous and batch calls, which is why it has suited you so far. Its `Get*` and `List*` wildcards let it read agents and sessions, but it grants no Claude Managed Agents write action: nothing that creates, updates, archives, deletes, processes or rotates.

For inference plus every Managed Agents action, attach `AnthropicLimitedAccess`. It contains all the `AnthropicInferenceAccess` actions, so your existing calls stay authorized. Like all five managed policies, it applies to `Resource: "*"`.